**Does Sonnet have a 4.8 to match Opus 4.8? I wanted to test them as a pair.**

Claude Sonnet has no current 4.8, and no current 4.7 either. Those two version numbers are current only for Opus, as `claude-opus-4-7` and `claude-opus-4-8`.

For a matched pair in the 4.x range, look at version 4.6, which is current in both families: Claude Opus 4.6 (`claude-opus-4-6`) and Claude Sonnet 4.6 (`claude-sonnet-4-6`). All four models named here are Active, with a 1M-token context window and 128K max output, so the same test inputs fit each of them. Avoid inventing a Sonnet 4.7 or 4.8 string, because incorrect model IDs cause Claude API errors.